When a team's signed contracts are scattered with no single home, the location is recorded as "manual upload," and the attorney gets prompted by the agent on every run. Teams with one location supply more specific details. A Drive or SharePoint setup is captured as an exact folder path or shared link, while a contract lifecycle management (CLM) system is captured by its name plus its own label for the "executed/signed" status. These recording rules for Claude appear in the cold-start-interview skill of the commercial-legal plugin, in Anthropic's claude-for-legal repository.